The `/btw` thread in the Claude Code VS Code extension collects the side questions you ask in the side question panel, and it survives window reloads. Claude Code keeps the newest 20 exchanges. Stored threads expire on the schedule of the `cleanupPeriodDays` setting, provided that Claude Code can safely determine the retention period. Click the trash icon in the side question panel to clear a thread. The panel requires extension v2.1.227 or later.